**If I put a cache breakpoint on the `tool_result`, everything up to it should stay cached on Claude Haiku 4.5 when the user replies. Correct?**

No. Claude Haiku 4.5 by default strips all earlier thinking blocks when a user message that isn't a tool result arrives, including blocks positioned before your breakpoint. Consider this Claude API request:

```text
User:      What's the weather in Paris?
Assistant: [thinking 1] [tool_use]
User:      [tool_result, cache breakpoint]
Assistant: [thinking 2] [text]
User:      [text, cache breakpoint]
```

The final text message removes `[thinking 1]` along with `[thinking 2]`. Because `[thinking 1]` comes before the `tool_use`, the content leading up to the `tool_result` breakpoint has changed. The prompt cache misses from `[thinking 1]`, earlier than the breakpoint you were counting on.